A driving school is moving its theory-test tutor from PHP to Ruby. The old code runs the rule-book search by hand so that the long excerpts get cached, and the developer plans to translate it line by line.

The two tool runners (beta SDK helpers that run Claude's tool calls in a loop) take opposite routes to a `tool_result` block carrying `cache_control`, the field that enables prompt caching.

PHP has no callback to mutate the generated block. You build `$toolResults` yourself and push them, which skips the runner's automatic append for that turn:

```php
$runner->pushMessages(
    ['role' => 'assistant', 'content' => $message->content],
    ['role' => 'user', 'content' => $toolResults],
);
```

Ruby lets the runner append the results. After `runner.next_message` returns, you mutate them in the message list, before the next request:

```ruby
last = runner.params[:messages].last
if last && last[:role] == :user && last[:content].is_a?(Array)
  last[:content].each do |block|
    block[:cache_control] = {type: "ephemeral"} if block[:type] == :tool_result
  end
end
```